**Line limits for wallet circles and the contract box**

About 21 characters at 9px fit on one line of the contract rectangle in a TRES transaction diagram, since each line gets 152px (the 160px width minus padding) and is centred at x=328. Longer text is cut short. Up to five such lines are allowed, showing name, subname, function, a monospace address and type. Wallet circles get fewer: no more than three lines for name, monospace address and role, with any wallet name over 10 characters truncated. These limits are set by tres-tx-story, a skill in the TRES Finance plugin for Claude Code.